**The audit log on our Claude apps gateway keeps recording `auth.denied` with `reason: invalid_token` on `/v1/logs` and `/v1/metrics`. Are developers' session tokens going bad?**

The likely culprit is `otelHeadersHelper` in a machine's managed settings. In a Claude Desktop session on that machine, Claude Code sends the helper's `Authorization` header to the gateway's telemetry relay where the session token should go, and the gateway denies it. Removing the helper from those managed settings resolves it.

There's a second trigger when Desktop bundles a Claude Code version before v2.1.307: an `Authorization` header placed in `OTEL_EXPORTER_OTLP_HEADERS`, or in a per-signal form of that variable, in the same settings produces an identical denial. On those versions, remove the variable.